**Getting fast mode in a cloud or self-hosted Remote session**

Someone running Claude Code on a cloud runner or a self-hosted runner who wanted fast mode gained two ways to get it on September 14, 2026, with version 2.1.271. The fast-mode setting on the host could apply to the Claude Code Remote session, or the person could type the command in the session:

```
/fast
```

Neither worked unconditionally. Fast mode applied in these Remote sessions only where the organization permitted it.